**Choosing between two versions of a prompt**

Two wordings of a prompt for Claude can be ranked by numbers instead of by impression. Each version is run on the sample inputs and its responses are graded and averaged; the version with the higher score, say 8.7 against 7.66, is the better performer. The developer may adopt that version or keep revising in pursuit of a still higher result. Comparing versions in this way is how scores are used in a prompt evaluation workflow.